**Q: Who writes the "skills" in Runway Agent, and how does Runway keep their quality up?**

Runway's in-house Technical Artists write them, drawing on years of working with media models. A skill captures the artists' best practices and quality bar for one specific type of output, which tells Claude, the agent's reasoning layer, what great work looks like and how to reach it. Before any skill ships, it is tested against the artists' standards. Improvements carry across users: when an artist makes a skill better, every session that uses it gets better too. Anthropic's case study on Runway notes that expertise once held by a few operators now reaches every user.